A customer of a recipe-planning app writes in to say that their meal plan failed last night. Lucia, the app's developer, has thousands of Claude traces from that evening and no way to tell which belong to this person.

Claude API OpenTelemetry spans have a string attribute for this, `user.id`, which holds the application's end user ID. Lucia's app has to supply it by sending the ID in the request's W3C `baggage` header. The value then appears on the request's API span and on the API spans under it, with an exception for turns. Once the app sends it, she can filter by `user.id` for later reports like this one.

Do not put an email address in this value. To protect user privacy, the Claude API drops any `user.id` that contains one. Lucia's app signs people in by email, so she sends its internal account ID instead.